An application that feeds its own video frames into a Zoom Video SDK session acts as a virtual video source. At initialization it is handed three things: a video sender to keep, a vector of `VideoSourceCapability` values, and a suggested capability. According to the Linux architecture guide in the Zoom plugin for Claude, frame sending starts in `onStartSend()` and stops in `onStopSend()`, a resolution change is signaled by `onPropertyChange`, and `onUninitialized()` sets the kept sender back to `nullptr`. The interface that defines these callbacks is `IZoomVideoSDKVideoSource`.

```cpp
virtual void onInitialize(IZoomVideoSDKVideoSender* sender,
                         IVideoSDKVector<VideoSourceCapability>* caps,
                         VideoSourceCapability& suggest) override {
    video_sender_ = sender;  // Store for sending
}
virtual void onUninitialized() override { video_sender_ = nullptr; }
```